**Smallest Python class that can back the Claude bash tool?**

Anthropic's example for `bash_20250124` uses three methods:

```python
import subprocess
import uuid


class BashSession:
    def __init__(self):
        keys = ["ANTHROPIC_API_KEY", "ANTHROPIC_AUTH_TOKEN", "ANTHROPIC_IDENTITY_TOKEN"]
        unset = [arg for key in keys for arg in ("-u", key)]
        self.process = subprocess.Popen(
            ["/usr/bin/env", *unset, "/bin/bash"],
            stdin=subprocess.PIPE,
            stdout=subprocess.PIPE,
            stderr=subprocess.STDOUT,
            start_new_session=True,
            text=True,
        )

    def execute_command(self, command):
        sentinel = f"__CLAUDE_BASH_DONE_{uuid.uuid4().hex}__"
        self.process.stdin.write(f"{command}\necho {sentinel}\n")
        self.process.stdin.flush()

        output = []
        for line in self.process.stdout:
            if sentinel in line:
                break
            output.append(line)
        return "".join(output)

    def restart(self):
        self.process.kill()
        self.process.wait()
        self.__init__()
```

`__init__` starts a single long-lived bash process with piped input and output in text mode. `execute_command` runs a command inside it and hands back the output joined into one string. `restart` kills the process, waits for it, and reinitializes. One piece is absent: a timeout. A complete implementation must kill a hung shell and everything it started, then restart the session.